**Q: People keep mentioning Oak's "curriculum principles". What are they, and does the Oak National Academy plugin for Claude use them?**

Oak National Academy has six curriculum principles:

1. knowledge and vocabulary rich
2. sequenced and coherent
3. evidence-informed
4. flexible
5. diverse
6. accessible

The Oak National Academy plugin, listed in the Claude marketplace, applies all six through its component `oak-curriculum-principles`. A second component, `oak-curriculum-principles-mcp-enabled`, works with the same six principles and grounds them in Oak's live curriculum data using the Oak Curriculum MCP server.